**Q: In the Code with Claude session "Designing multi-agent systems: when to split, when to sandbox, what to ship", I assume each agent both works out the material and writes the docs for it. Correct?**

No, the architecture described in that session splits those two jobs. Understanding agents are separate from writing agents, so comprehension and drafting belong to different agents. That separation is one of three design elements listed for the system, in which Claude generates a fully branded documentation site from a connected GitHub repo or a pasted URL. The second is clean context windows, a context window being the text that a model has in view while it works. The third is sandboxed agents, which run in an isolated environment and are equipped with unix tools.